**Running Claude Code commands and focus-dependent shortcuts in VS Code**

Some shortcuts in the Claude Code VS Code extension work only while Claude has focus. Before pressing one of them from the editor, shift focus to the prompt box with the **Focus Input** command. If you'd rather call a command by its name, most of them can be found by typing "Claude Code" into the Command Palette, which opens with `Ctrl+Shift+P` (Windows/Linux) or `Cmd+Shift+P` (Mac).